**A key has the "Admin Console" badge, but I can't find a field for it anywhere in the console. Am I missing something?**

Some keys have no field on the console's pages. For Claude Desktop on third-party (3P) deployments, the badge means that the key takes effect where your organization manages the app from the Enterprise Admin Console. If the badge shows no hover text, the hosted configuration can hold the key. Set it on the console's pages, or, where no page offers a field, import a configuration file or use the Admin API.

A key with no badge and marked "Not available" is different: the hosted configuration can't hold it, so you can't set it from the console.